Looking at a long list of permissions for lobby screens and room wallpapers, a university IT intern wonders whether there are dozens of separate things to keep track of. There are far fewer. In the granular scopes reference of the Zoom plugin for Claude (anthropics/knowledge-work-plugins, oauth skill), the Zoom Rooms Content endpoints draw on only four resources. The resource is the third part of an OAuth scope string, after `zoom_rooms:` and the action:

```
digital_signage_library_playlists
digital_signage_library_contents
background_library_content
background_library_folder
```

Two belong to the Digital Signage library and two to the Zoom Rooms background image library. The spelling differs between the pairs: the signage resources are plural (`playlists`, `contents`), while the background resources are singular (`content`, `folder`). The intern can sort every Zoom Rooms Content endpoint under one of these four names.